Create Federation Issuer, `POST /v1/organizations/federation_issuers`, is a beta endpoint of the Claude API. It registers an OpenID Connect (OIDC) issuer that Anthropic will then trust for workload identity federation (WIF) in your organization. The call needs an OAuth access token with the `org:admin` scope, held here in `$ACCESS_TOKEN`; an Admin API key does not work.

```bash
curl https://api.anthropic.com/v1/organizations/federation_issuers \
    -H 'Content-Type: application/json' \
    -H 'anthropic-version: 2026-10-21' \
    -H "Authorization: Bearer $ACCESS_TOKEN" \
    -d '{
          "issuer_url": "https://token.actions.githubusercontent.com",
          "name": "github-actions"
        }'
```